**Q: Isn't Kuliko AI just another tool for cramming answers before a test?**

That is not how Kuliko presents it. The Kuliko AI listing in the Claude marketplace says the product is "Built on proven learning science like spaced repetition and active recall," two study methods that it names as the way users study with it. The stated goal is real understanding, which the listing contrasts with memorizing answers, and it describes the AI as "designed for mastery—not shortcuts." Kuliko sums up its position with the line "Finding an answer isn't the same as being ready." These are Kuliko's own claims about its product.